**Checking tool calls that bypass the approval callback**

A permission check placed in a Claude Agent SDK app's `canUseTool` callback can appear to do nothing for certain calls. Three things cause this: a matching allow rule (from `allowed_tools` in Python or `allowedTools` in TypeScript, for instance), the `acceptEdits` permission mode, and the `bypassPermissions` permission mode. Each approves calls so that the callback's checks are silently skipped. To examine such auto-approved calls anyway, move the logic to something that also runs for them, which is a `PreToolUse` hook.